The first link for user profiles, the records that tie requests to end customers, varies by cloud platform:

- Claude Models on Google Cloud (Google managed): each Google Cloud project that sends user profile IDs.
- Claude in Microsoft Foundry, hosted on Anthropic: the organization that holds your Foundry resource.
- Claude Platform on AWS: nothing, provided your organization there creates the user profiles.
- Claude Models on Google Cloud (Anthropic managed): nothing, on the same condition.

Choose the profile-creating organization carefully, because you can't unlink an account or project yourself.